A developer at a furniture wholesaler is writing her first script to pull customer records from the company's CRM, and she needs to know where to send requests and how to identify herself. The Salesforce REST API reference in the salesforce plugin of Anthropic's claude-tag-plugins repository (`salesforce/skills/salesforce-api/references/api.md`) gives one base address for all requests: `${SALESFORCE_INSTANCE_URL}/services/data/vXX.0/`. The `vXX.0` segment is the API version, and the reference uses `v66.0`, the Spring '26 release. Her requests carry a bearer token in the `Authorization` header, and any request with a body also declares JSON as its content type.

```
${SALESFORCE_INSTANCE_URL}/services/data/v66.0/

Authorization: Bearer ${SALESFORCE_ACCESS_TOKEN}
Content-Type: application/json          # on any request with a body
```